**How much validation does Claude's IP allowlist API do to stop me from locking things out?**

Very little. While the allowlist is on, the beta Admin API (header `anthropic-beta: admin-ip-allowlist-2026-10-22`) checks only that the new list keeps the address you're sending the request from. It doesn't protect your users or your other systems, so a list that keeps your script's address and drops theirs passes that check. While the allowlist is off, the API doesn't make the check at all.

The allowlist also applies to the management calls themselves. When it's on, send them from an address that is on the list. IPv4 and IPv6 each need their own range, so confirm which one your machine uses for the request.